**Q: My Claude Code mod customizes `TurnDuration` and it looks fine in my terminal, but a colleague on the Desktop app sees nothing. What's wrong?**

Nothing is broken: `TurnDuration` renders only in the Terminal. It is one of the render sites, the interface extension points that a mod's `ui.render` hook sees as `e.component`, and several of them belong to a single app.

The Terminal-only group includes `Placed`, `ToolProgress`, `TurnDuration`, and `InfoNotice`. `Ask`, the area above a tool's permission prompt, is also Terminal only, and it requires Claude Code v2.1.333 or later. Going the other way, `Backdrop` renders only on Desktop.

For content that both of you need to see, choose a site such as `Pane` or `AbovePrompt`, which render on Terminal, Desktop, and VS Code.